`limit` is a value that Claude can put in its search input when it calls the tool search tool, the Claude API feature for finding tools in a catalog. It accepts any integer from 1 to 10,000. Without it, the default applies and a search returns up to 5 matching tools. A regex search input that asks for as many as 12 results looks like this:

```json
{"pattern": "github_", "limit": 12}
```